The reporting page that Devon's team maintains builds its content on request and sends nothing for about 45 seconds. Whenever he asks Claude Code to read it, the fetch ends with `No data for 30s`.

That message comes from the silence limit of WebFetch, Claude Code's page-download tool. The environment variable `CLAUDE_CODE_WEBFETCH_SILENCE_MS`, available in Claude Code v2.1.333 or later, is the maximum number of milliseconds WebFetch waits with no data before failing. Its default is `30000` on v2.1.336 or later. Raising it to 55 seconds covers Devon's page:

```bash
export CLAUDE_CODE_WEBFETCH_SILENCE_MS=55000
claude
```

Setting `0` turns this particular limit off, but that does not guarantee an unlimited wait. With `0` or any value above `60000`, a fetch can still time out after 60 seconds with no data, so a page that stays quiet for two minutes may fail anyway.